"Can we wipe last season's data by turning off our encryption key?" asks the product owner of a bowling-league recap writer, who wants a clean slate before autumn. The app's Claude Platform workspace is encrypted with a key from the company's own key management service.

The answer is no. With a customer-managed key (CMEK), revoking or disabling the key removes Anthropic's ability to decrypt what the key protects, within about an hour. It doesn't delete the data, and it doesn't undo reads that have already happened. A small set of records also stays outside the key altogether. On top of that, once the key has taken effect, requests to the workspace start failing up to an hour after the change, so the recap writer would stop working.

A disabled key can be re-enabled. Deleting the key is different: that action can't be undone.